# Office-hours notes: three stumbles with the `ant` CLI

Students in the Claude API study group brought these problems with `ant`, the command-line tool for Claude Platform.

**Mei: "I installed from source, but my shell can't find `ant`."**
Mei had run `go install github.com/anthropics/anthropic-cli/v2/cmd/ant@latest`. We first checked her Go version, since 1.26.11 is the minimum. It was fine. The binary was in `$(go env GOPATH)/bin`, a directory absent from her `PATH`, and this line fixed it:

```bash
export PATH="$PATH:$(go env GOPATH)/bin"
```

**Jonas: "My Windows script ignores my sign-in."**
He had installed `ant` inside Windows Subsystem for Linux (WSL) using the curl command, `curl -fsSL https://platform.claude.com/install/ant.sh | sh`, and signed in there. His script, however, ran outside WSL. Code finds a WSL sign-in when it runs inside WSL as well, so he moved it.

**Adaeze: "I copied the field names from the JSON body as flags."**
She had typed `--max_tokens` and `--messages`. The flags of `ant messages create` mirror the Messages API body with small differences:

| Body field | Flag |
|---|---|
| `model` | `--model` |
| `max_tokens` | `--max-tokens` |
| `messages` (an array) | `--message` (one object with `role` and `content`) |

Her corrected command, which prints Claude's JSON response:

```bash
ant messages create \
  --model claude-opus-5-6 \
  --max-tokens 1000 \
  --message '{role: user, content: "List three uses of graph theory."}'
```

Adaeze authenticates with an API key. That works with this command, provided the CLI has been installed first.